A finding, in risk detection for self-hosted Claude Managed Agents, is one risky act in a session. It includes excerpts from the transcript and a type of risk, such as **Followed a prompt injection**. Most findings also carry a recommended fix with a link to the page where you make it. Agent fixes include turning off tools the agent doesn't need or changing a tool's permission. Vault fixes include moving a secret into a vault or replacing it, and memory store fixes include editing or removing a memory.